**Example `Taskpane.Url` line with your own Entra app**

The `Taskpane.Url` line of a Claude for Outlook manifest, after editing so the add-in uses an organization's own Entra application, looks like this:

```xml
<bt:Url id="Taskpane.Url" DefaultValue="https://pivot.claude.ai/?m=outlook-1.0.0.5&amp;graph_client_id=YOUR_CLIENT_ID"/>
```

`YOUR_CLIENT_ID` stands for the app's client ID. The version number, `1.0.0.5` here, can be different in your file. Type the separator as `&amp;` exactly, because an XML file cannot contain `&` on its own.